Claude Fable 5 and Claude Mythos 5 use the tokenizer that was introduced with Claude Opus 4.7. A tokenizer splits text into tokens, and this one produces roughly 30% more tokens for the same text than models before Claude Opus 4.7 do. The exact increase depends on the content and the shape of the workload. The token counting API measures a prompt under this tokenizer when the request sets:

```json
"model": "claude-fable-5"
```